Use these questions to check readiness before deploying:

- Is one or more Model Context Protocol (MCP) servers running in the private network?
- Does the network allow the required outbound connections?
- Is there a Kubernetes cluster, or a VM that has both Docker and Docker Compose?
- Has a tunnel been created, or will the Helm install create it?
- Can the deployed components authenticate to the Tunnels API?

Together these five items are the prerequisites for MCP tunnels on Claude Platform, which is in research preview.